**My `canUseTool` callback denies anything with `dangerouslyDisableSandbox` set, so nothing can leave the sandbox without going through my code. Correct? (TypeScript Agent SDK)**

Not quite. The handler does not receive every unsandboxed request. With `allowUnsandboxedCommands` enabled in the `sandbox` option, the model asks to leave the sandbox by setting `dangerouslyDisableSandbox: true` in the tool input. Claude Code evaluates permissions for those requests, and some of them skip `canUseTool`. One example: when an allow rule like `Bash(curl *)` approves the command, Claude Code skips the handler.

Your deny logic covers only the requests that reach it, so review your allow rules as well, because these commands have full system access. Commands matching `excludedCommands` are another route out, since they run unsandboxed with no model involvement.